In a Kubernetes cluster that hosts a weather-report writing agent, an administrator wants to halt a long background job but has no identifiers for it. Searching logs has turned up nothing useful.

The job is a workflow run on self-hosted Claude Managed Agents. Under dynamic workflows (beta), an agent writes a script that starts many agents, and the server runs it in the background. The `cma-server sched` command lists the open runs with their session IDs and run IDs:

```bash
kubectl -n cma-server exec deployment/cma-server -- /usr/local/bin/cma-server sched -config /etc/cma-server/config.yaml runs
```

One condition changes the command. If the server values file sets `earlierNames: true`, the administrator must use the earlier object names in it. The listed IDs are what's needed to end a run.